# The clean-break rollout of sessionless MCP

SEP-2567 (created 2026-03-11, Final) made a breaking change to the Model Context Protocol (MCP). It removed the protocol-level session, leaving explicit state handles, which are server-minted IDs carried by the model between tool calls, as the way to express cross-call state. Servers that rely on session state are the ones affected, and there is no single migration recipe: stdio servers, HTTP servers, gateways, and servers using the session ID for telemetry or auth each follow their own path.

Breaking changes can be phased in, but this one was not. The SEP specified that sessions disappear in the next spec version without a deprecation window. A server that still needs session-scoped state simply stays on the older protocol version until it has adopted handles.

Protocol version negotiation is what makes this workable in a mixed deployment. Consider a client that supports both versions and connects to three servers, one of which has not migrated. The client speaks the old protocol to that one server and the new protocol to the other two.

The reason for avoiding a transitional version lies in caching. List endpoints such as `tools/list` cannot be cached if any connected server might be session-scoped. Shipping a version in which clients supported both modes simultaneously would have kept that possibility alive and cancelled the caching benefit.

Clients gain from the break. Under the new protocol they stop tracking and resending session identifiers, they have no need to work out whether a particular server is stateful, and they can safely cache the results of list endpoints.

As a Final SEP, the proposal is a historical record of the accepted design. Later protocol changes are reflected in the current MCP specification and its changelog.